**Legacy status of `GET /v1/organizations/analytics/cost_report`**

`GET /v1/organizations/analytics/cost_report`, the Claude API endpoint called Get Cost Over Time, belongs to the legacy Claude Enterprise usage and cost reports. It returns USD cost in time buckets for Claude Enterprise organizations whose API key has the `read:analytics` scope. New integrations should not be built on it. They should call the cost endpoint of the Usage and Cost Analytics API instead.

```
Legacy:            GET /v1/organizations/analytics/cost_report
New integrations:  GET /v1/organizations/analytics/cost
```